**Appearing to be cut off at a Claude plan limit**

A Pro, Max, or Ultra subscriber who uses up a session or weekly limit may see a limit warning and assume that Claude has stopped working. The warning alone doesn't mean that, because it can briefly remain visible while billing changes over. Sending another request settles the question: it succeeds if the account has pay-as-you-go usage turned on and has funds available for it. The feature that carries the request is usage credits, which are enabled under Settings > Usage.